HIPAA status for Claude's citations feature is the single word Eligible. Citations, available through the Messages API at `/v1/messages`, return the document passages that support each claim Claude makes. The feature's data handling information does mention restrictions for Covered Models, but that note belongs to the zero data retention status. No such note is attached to the HIPAA status.